**Code review: parsing several JSON objects from a Claude response in Python**

The change under review takes `message`, the reply text from a Claude API call made with the Anthropic Python SDK, and parses it like this:

```python
start = message.index("{")
end = message.rfind("}")
result = json.loads(message[start : end + 1])
```

*Comment 1.* This slice is a recognized technique. The Claude Cookbook JSON mode recipe (March 3, 2024) uses the same span, first `{` through last `}`, to pull an object out of a reply that has other text around it. The new prompt, however, is long and requests one dictionary per athlete. With multiple JSON outputs in the reply, a brace search no longer does the job.

*Comment 2.* Change the prompt so that Claude wraps each dictionary in its own `<athlete_name>` tags. Tagging JSON with XML is the approach meant for complex prompts, it makes the pieces easy to collect, and it works on every Claude model.

*Comment 3.* Replace the slice with a regex extractor and parse the matches one by one:

```python
import json
import re

def extract_between_tags(tag: str, string: str, strip: bool = False) -> list[str]:
    ext_list = re.findall(f"<{tag}>(.+?)</{tag}>", string, re.DOTALL)
    if strip:
        ext_list = [e.strip() for e in ext_list]
    return ext_list

athlete_name_dicts = [json.loads(d) for d in extract_between_tags("athlete_name", message)]
```

The result changes type. Callers now receive a list of dictionaries, one for each pair of tags, where the old code returned a single dictionary.

*Comment 4.* The third argument, `strip`, is optional and is `False` unless set. Passing `strip=True` runs `.strip()` on every match before the list is returned. The recipe's own calls leave it at the default and feed the matches directly to `json.loads`.